Agents operating autonomously on complex tasks, with limited human oversight, were reported by 12% of surveyed organizations. Multi-step agents spanning functions or end-to-end processes were reported by 16%, and multi-step agents confined to one department by 29%. Added together, the three shares make up the 57% total for multi-step agent workflows that Anthropic gives in its 2026 State of AI Agents Report.